**Exercises with solutions: interpreting Managed Agents session webhooks**

The setting for all four problems is a multiagent Claude Managed Agents session, in which a coordinator on the primary thread opens child threads for subagents. The session has a budget, a cap at which it pauses.

**1.** A nightly scheduled deployment sends `deployment_run.succeeded`. Has the agent finished the job?

*Solution.* Unknown. The event establishes that the run created its session. Fetch the deployment run, take its `session_id`, and subscribe to that session's events to watch the work.

**2.** `session.thread_idled` arrives. List the possible causes and say which thread it concerns.

*Solution.* A subagent thread is waiting for input, or it is paused because the session reached its budget cap. The event is never about the primary thread. The same restriction holds for `session.thread_terminated`, sent when a child completes its work or the thread is archived.

**3.** The whole session pauses at its cap with no thread waiting on anything. Which session-level signals appear?

*Solution.* The `session.budget_reached` webhook reports the pause and fires no more than once per budget value. A `session.status_idled` webhook fires too, and the `session.status_idle` event on the stream has `stop_reason: budget_reached`.

**4.** Change problem 3 so that one thread is waiting on a tool ask. What differs?

*Solution.* At the session level the pending tool ask takes precedence over the cap, so the handler cannot count on seeing `stop_reason: budget_reached`.

**Bonus.** A log shows three `session.thread_created` events with distinct event IDs. Does that prove three subagents? It does not, because a consultation of the session's advisor fires that type just as opening a subagent thread does.